A freelance developer building a booking site has no security colleague. She wants one last check for exploitable flaws before she opens each pull request (PR).

The `/security-review` command performs that kind of check. Anthropic Deputy CISO Jason Clinton described it in a July 21, 2026 article as generally available and as the productized version of his team's internal review workflow. It works in three steps: it looks for places where potential attacker-controllable input enters, it scans for suspicious links, and then it verifies its findings.

Anthropic's team started by making the command part of the agent's instructions. A CLAUDE.md file told the agent to run `/security-review` as a final step before opening a PR, because code generated under secure coding guidelines still does not all come out perfect. The freelancer could put the same instruction in her own CLAUDE.md file.